**Our security team already runs Splunk. My understanding is that Claude Cowork's telemetry fits that kind of pipeline and can be matched to Compliance API data. Is that right?**

That is right on both counts. Anthropic stated on April 9, 2026 that the OpenTelemetry (OTEL) events emitted by Claude Cowork are compatible with standard SIEM pipelines, and it named Splunk and Cribl as examples. The matching works through a shared user account identifier, which lets admins correlate OTEL events with Compliance API records. Check your plan first, since OpenTelemetry is available on Team and Enterprise plans.